May 30, 2024 and June 20, 2024 marked two different Anthropic releases, and treating them as one event is a factual error. The June date belonged to a model, Claude 3.5 Sonnet, which reached general availability that day. The May date belonged to a capability that had already reached general availability by then: tool use, which lets Claude ask for a tool to be executed.